Agent Skills, the folders of instructions, scripts, and resources that extend Claude, have two prerequisites when used through the API. The first is credentials, either for the Claude API or for a cloud platform that offers Skills. The second is the code execution tool, which has to appear in the `tools` array of the request.